**Q: Found the bug, I think. We use Okta for our MCP connector, and `/.well-known/oauth-authorization-server` returns `404`. That must be why Claude won't connect?**

That `404` isn't a bug if the other discovery endpoint answers. For authorization server metadata, Claude tries `/.well-known/oauth-authorization-server` (RFC 8414) first and then falls back to `/.well-known/openid-configuration` (OpenID Connect Discovery 1.0). Only one of the two has to work, so a `404` on one is expected when the other returns `200`. Most hosted identity providers, including Auth0, Okta, Microsoft Entra, Keycloak, and Supabase Auth, only serve `/.well-known/openid-configuration`. Request that path on your authorization server's issuer host from a public network. If it returns `200`, look for another cause.